Service Account User and Service Account Token Creator must not be granted to the Google Cloud identity of Claude Code's self-hosted Agent Proxy on itself, on the orchestrator's service account, or on their project, folder, or organization. Owner, Editor, and any role that grants roles or creates service account keys are ruled out as well. One grant stays: the Token Creator grant that a credential file's Workload Identity Federation or service account impersonation needs. Don't let sessions use the federated principal or source credentials that have that grant.